**Worked Example: Three Puzzles in a React Native Zoom Meeting App**

Consider a developer building on Zoom's React Native Meeting SDK wrapper who starts from the example app and consults the troubleshooting notes in the Zoom partner-built plugin for Claude, found in anthropics/knowledge-work-plugins.

**Puzzle one: the join is blocked.** The developer leaves the password field blank because the example UI reads "Password Optional," and the join does not go ahead. The notes account for this as a mismatch between the example's UX and the API's shape: the example code blocks joining when the password is empty. In the wrapper type, `password` is optional, and runtime behavior depends on how the meeting is configured.

**Puzzle two: an Android crash.** Next, the developer calls `updateMeetingSetting` on Android without supplying a language, and the app throws. The notes point to a weakness that fits the symptom. The Android bridge, the wrapper's Android-side code, retrieves the value as follows and splits it without robust null checks:

```
config.getString("language")
```

Passing a missing or invalid language can crash or throw, according to the notes, so the developer supplies a valid one.

**Puzzle three: which SDK version to match.** While checking compatibility, the developer reads that the Meeting SDK wrapper is based on the native Video SDK version. The notes found this wording in crawled React Native docs and consider it a likely docs wording issue. Following their advice, the developer aligns the implementation to the Meeting SDK package/version compatibility docs.